A startup's general counsel is reading the data terms of a customer-support tool. One clause lets the supplier use her company's data for "service improvement", and she wonders what that could cover.

The dpa-review skill, which belongs to the privacy-legal plugin in Anthropic's claude-for-legal repository, has a specific answer. In its protective review, run when the user's company is the controller and the Data Processing Agreement (DPA) comes from a vendor, it treats a "service improvement" clause as potential training on the controller's data. The skill's direction to Claude is to strike the clause. Processing is then limited to providing the service to the controller. The proposed change goes into a review memo, which is a draft for attorney review and not a legal conclusion.